Before recommending Claude's drawn-in-chat charts to her translation agency, Kerry-Ann Molina needed to know who could use them, since her colleagues are on different plans and some work in Claude Cowork. Anthropic's post gives two dates. At the announcement on March 12, 2026, Claude's in-line interactive charts, diagrams and visualizations were released in beta in chat conversations and were available on all plan types. An update dated April 22, 2026 said the feature was now also available in Claude Cowork on all paid plans. Colleagues chatting with Claude are covered on any plan type, while using the visuals inside Cowork applies to paid plans.